**Q: I run Claude Code on a remote box through an SSH session in Claude Desktop. Since the work happens on the server, it should run to completion however long I'm offline, correct?**

Only partly. A task in an SSH session can keep going while Desktop is disconnected, but with a Claude account it can stop when its sign-in expires. A long disconnection therefore doesn't guarantee that the task finishes.

For large refactors, test suites, or migrations, consider a cloud session: select an environment under **Cloud** in the environment selector when you start. Cloud sessions continue even if you close the app or shut down your computer. Decide at the start, because an SSH session can't be moved with **Continue in cloud**.